**Who must preserve what, and from when**

A notice telling people to preserve material for a legal matter has to identify the matter by name and reference number, say who must preserve (the custodians), set out the date range, data types and systems that are in scope, give the outside counsel contact, and state the effective date. Those five items form the list that Claude is directed to request from the user for a discovery hold in Step 4 of `/legal-response`, a skill in Anthropic's Legal Productivity Plugin. Qualified legal professionals should review the generated notice before it is sent.